A pick-several field in a Model Context Protocol (MCP) `elicitation/create` form can bound how many options the user chooses. To ask for at least one selection, the field sets `"minItems": 1`. To cap the selection at two, it sets `"maxItems": 2`. Either bound can be left out. Schema version 2026-07-28 offers both properties on the multi-select schema with display titles, `TitledMultiSelectEnumSchema`, and on the one without them, `UntitledMultiSelectEnumSchema`.